A freelance web developer named Tomás wants a second pair of eyes on his branches, but he assumes an automated bug check must be reserved for large company accounts. He also wonders whether it would show up as a separate charge.

The `/code-review` command in Claude Code works on any plan. He types it at the Claude Code prompt, and Claude checks the changes on his branch for correctness bugs and reports them in the conversation.

Billing follows from where the review runs. It runs in his own session, so it counts the same way as the rest of that session's work: toward his plan's usage, or toward API billing if the session is billed through the API. When Tomás reviews several branches in one afternoon, each review draws on that same usage.